Launch is six weeks away for a car-rental company's first customer-facing Claude feature. The developer responsible has working calls to the Claude API, but she suspects that many teams have built something similar before, and she wants thorough guidance aimed at production before she settles the design. Short samples no longer answer her questions.

The Claude Platform resource for this stage is the set of use case guides. They are in-depth production guides for building common use cases with Claude. The starting point is their overview page:

```
https://platform.claude.com/docs/en/about-claude/use-case-guides/overview
```

She opens the overview and checks whether her feature matches one of the common use cases covered there. The guides fit her situation on both counts that matter to her: they go into depth, and they are written with production in mind.